**`/help`, `/hooks`, `/ide`, and `/keybindings` in Claude Code**

These four commands run from inside a Claude Code session:

- `/help` shows help and the available commands.
- `/hooks` displays hook configurations.
- `/ide` manages IDE integrations and reports their status.
- `/keybindings` opens your keyboard shortcuts file.

Like every Claude Code command, each one is recognized only when it comes at the start of your message.